A platform lead at an e-commerce company is leaving. Over two years he created the credentials that several internal scripts use to manage people in the company's Claude Enterprise organization, and he may have copies on his own machine. The exit checklist only removes his account.

Removing the account leaves those credentials valid. Admin API keys belong to the organization, and a key's secret still works for anyone who has a copy, even after its creator is gone.

The checklist needs a key replacement, carried out in this order:

1. Create replacement Admin API keys.
2. Switch the integrations to the new keys.
3. Delete the old keys.

Deletion comes after the scripts have moved over. The old keys will not lapse if left alone, because a key created in claude.ai does not expire.